**Keeping the Zoom SDK token in a configuration file**

To load a JWT (JSON Web Token) from a file, the Windows Meeting SDK example in the Zoom plugin uses a `config.json` with three keys, shown here with placeholder values:

```json
{
  "sdk_jwt": "eyJhbGciOiJIUzI1NiIsInR5cCI6IkpXVCJ9...",
  "meeting_number": "1234567890",
  "passcode": "meeting_password"
}
```

The file is parsed with `json/json.h` into a `Json::Value` named `config`, and the token is turned into a wide string:

```cpp
std::string jwt_str = config["sdk_jwt"].asString();
jwt_token = std::wstring(jwt_str.begin(), jwt_str.end());
```

A missing file, a parse failure, or a missing `sdk_jwt` each produce an error message. The function that does this work is `LoadJWTFromConfig`.